**`category` and `explanation` in a Claude API refusal**

`category` and `explanation` are fields of `stop_details`, the object that describes a Claude Messages API refusal (`stop_reason: "refusal"`). `category` is intended for code, and that code should accept values it doesn't recognize. `explanation` is meant for display and should not be parsed. When the refusal maps to no named category, both fields are `null`. That `null` is final; it is not a placeholder for a value to come. Abridged:

```json
{
  "stop_reason": "refusal",
  "stop_details": {"category": null, "explanation": null}
}
```